**Avoiding an under-count of an RBAC Role's feature access**

A script that checks a role's permissions only for per-feature actions such as `chat` can report less access than the role really has. With the Claude API's List RBAC Role Permissions endpoint, part of the role-based access control API for Claude Enterprise organizations only, a single entry may grant many product-feature entitlements at once. The script should count such an entry as granting each entitlement it covers. The entries to look for are the blanket rows: `capability_access_all`, covering every product feature except `inference_hooks_inspection`, and `capability_access_all_ga`, covering the stable-feature subset at permission-check time.